# Briefing: Cameras, Microphones and Speakers in the Zoom Video SDK for Windows

This briefing follows the Video SDK skill of the partner-built Zoom plugin in `anthropics/knowledge-work-plugins`.

**Where to look.** The skill's task map sends you from the root `IZoomVideoSDK` to `IZoomVideoSDKVideoHelper` to start your camera and to `IZoomVideoSDKAudioHelper` to mute a user. Chat (`IZoomVideoSDKChatHelper`) and screen share (`IZoomVideoSDKShareHelper`) also hang off the root. Receiving video begins elsewhere, at `IZoomVideoSDKUser`, which leads to `IZoomVideoSDKCanvas` for subscribing to video and to `IZoomVideoSDKRawDataPipe` for raw YUV frames.

**Camera.** The video helper has `startVideo()`, `stopVideo()`, `switchCamera(deviceId)` and `startVideoCanvasPreview(hwnd, aspect, resolution)`. Its `getCameraList()` returns `IZoomVideoSDKCameraDevice` items, each with `getDeviceId()`, `getDeviceName()` and `isSelectedDevice()`.

**Microphone and speaker.** The audio helper has `startAudio()` and `stopAudio()`, plus `muteAudio(user)` and `unmuteAudio(user)`. Devices are listed by `getMicList()` and `getSpeakerList()` and chosen by `selectMic()` and `selectSpeaker()`.

**Testing and tuning.** Separate settings helpers configure devices and behavior. `GetAudioDeviceTestHelper()` runs tests through `startMicTest()`, `stopMicTest()`, `playMicTest()`, `startSpeakerTest()` and `stopSpeakerTest()`. Audio options live under `getAudioSettingHelper()`: `enableStereoAudio()`, `enableAutoAdjustMicVolume()` and `setEchoCancellationLevel()`. Picture options live under `getVideoSettingHelper()`: `enableMirrorEffect()`, `enableHDVideo()` and `setVideoQualityPreference()`. A fourth, `getShareSettingHelper()`, holds `setShareScreenSetting()` and `enableGreenBorderWhenSharing()`.